A video editing assistant calls a rendering tool that takes minutes, and the app holds everything until the render finishes before replying to Claude. Async tools on Claude Platform fit this case: the app answers the slow tool call immediately and delivers the result later.

Before using them, check the model with the Claude Models API. Each model's `capabilities` object includes `async_tools`, which reports support. When `async_tools.supported` is `false`, a request gets a 400 error if it contains either of these:

- the `wait_20261101` tool
- a `tool_result` block with `status: "running"`

The assistant can read the flag for the selected model and, when it is `false`, omit both and keep waiting for renders as it does now. A `true` value means the model supports async tools, though a request can still be rejected for other reasons.